INC-2044, a fictional incident thread used as a test fixture in Anthropic's oncall-kit repository, ends with a lesson about proxy signals, meaning measurements watched as a stand-in for the thing that is actually broken. Mel Ortiz records it this way: "a healthy proxy proves only the path it measures — we cleared this on merge health while the actual symptom was webhook delivery." In the thread, merges were the proxy. Kai Chen points out that "merges flowing" never proved delivery was healthy, because merges and webhook delivery run on different paths.